Choosing between a short and a long identifier comes up for only one current Claude model. For 17 of the 18, the alias is the only ID listed, so there is nothing to decide. The remaining model also has a full ID ending in `20251001`, and the guidance for Claude API code is to use aliases wherever they are available. That model is Claude Haiku 4.5: write `claude-haiku-4-5` in preference to `claude-haiku-4-5-20251001`.